**Which advisor settings are risky to change once a conversation is running?**

*I'd like to switch on `caching` for the advisor after a few turns. Feels like a harmless performance toggle. Our histories include thinking blocks.*

It counts as an edit to `tools`. For the Claude API's advisor tool (beta, header `advisor-tool-2026-03-01`), changing `model`, `max_uses`, `max_tokens` or `caching` is such an edit, and so is removing the tool. Any edit to `tools` invalidates the thinking blocks already in the conversation history.

The consequence depends on the executor, the model generating the response: if it runs the prefix check, the request can get a 400 error. To make the change anyway, set `thinking.block_binding.prefix_mismatch_behavior` to `"drop_block"` on that request and all later ones. That setting is in beta and needs the `thinking-binding-controls-2026-08-01` header.